A founder who built her startup's first product by hand has spent years in hiring and planning meetings. She wonders whether anyone who stepped away from programming for that long has really returned to putting changes into a live product.

Andy Fang, co-founder and CTO of DoorDash, described such a return in Anthropic's Office Hours interview with Boris Cherny. Back in 2013, he said, he was writing all the DoorDash code directly himself in a dorm room at Stanford. As the company scaled, he stopped coding after a while.

Claude Code was what ended the gap. "It wasn't until I was using Claude Code that I actually was shipping production code in our code base again," Fang said. He summed it up with the words "So I had a major comeback."